**Show it always or leave it out: the choice for sample dialogues**

Building demonstration turns for a Claude Messages API prompt, or loading a log from another chat system, raises one question for each embedded system note: should the model read it? If so, send it with no `clear_at`, and it renders on every request. If not, exclude it. Marking it turn-scoped (`clear_at: "next_user_message"`, beta `mid-conversation-system-clear-at-2026-08-21`) achieves nothing, because an assistant turn and a user message after it mean it never renders.

That freedom covers self-written history only. When resending a conversation containing Claude's returned thinking blocks, no message may change, and `clear_at` must be kept.